**Q: My rule fires whenever `purview_sensitivity_labels.type` equals `found` in the Claude Compliance API's file metadata, but it's flagging files that have no Purview label at all. What am I missing?**

The `found` type alone does not mean that the file had a label. In the Get file metadata response (`GET /v1/compliance/apps/chats/files/{claude_file_id}`), `found` can come with an empty `labels` list, and that combination is the only one that means the file had no Microsoft Purview sensitivity label when it was uploaded.

A rule that looks for labeled files must therefore test the entries of `labels`, not only `type`. For the opposite check, count a file as unlabeled only on `found` with empty `labels`. These values come from unsigned text inside the file, so a match is a signal to alert on and not proof of classification.